**On or off? A switch reference for Keycloak realms serving Managed Agents**

Several switches need deliberate positions when Keycloak accepts the workload authorization grants that a self-hosted Claude Managed Agents deployment signs. The deployment appears in the realm twice: as a **JWT Authorization Grant** identity provider with the deployment's issuer URL, and as a client that allows this provider and uses any ID except that issuer URL.

| Switch | Location | Position |
| --- | --- | --- |
| **Use JWKS URL** | Identity provider | Off |
| **Client authentication** | Deployment's client | On |
| **Full scope allowed** | Dedicated scope of the deployment's client | Off |
| **Include in token scope** | **Settings** tab of each MCP client scope | On |
| **Client authentication** | Introspection client | On |
| **Standard Token Exchange** | Introspection client | Off |

Each switch comes with companion work.

*Provider.* With **Use JWKS URL** off, the key set is pasted into **Validating public key**.

*Deployment's client.* The one permitted flow is **JWT Authorization Grant**. Choose **Signed JWT** on **Credentials**, and import the same key set on **Keys** as a **JSON Web Key Set**. On **Client scopes**, strip the list down to `basic`, and open its second page, where `roles` and `web-origins` also await removal.

*MCP client scopes.* Each one is named after a scope of the MCP server, so collect the server's exact scope names and exact URL first. These client scopes join the deployment's client afterward, as optional.

*Introspection client.* It exists only if the MCP server introspects tokens. In that case every MCP client scope gains a second **Audience** mapper, with this client entered in **Included Client Audience**.